**How long must a conversation keep dropping blocks?**

Only until the invalid thinking is out of its history. Say a Claude API conversation on `claude-mythos-5-2` has two thinking blocks from before an edit, which are dropped on each request, and two newer ones that are kept. Delete the older pair and leave the newer pair alone. Provided nothing else in the conversation has changed, you can stop sending `"drop_block"`, and requests with the beta header `thinking-binding-controls-2026-08-01` pass with `thinking.block_binding.prefix_mismatch_behavior` set to `"error"`.